A deal principal is looking at a software company that also earns fees for installing and customizing its product. He wants to trace how sales turn into profit and whether those fees drag the margins down. The unit-economics skill in the private-equity plugin of Anthropic's anthropics/financial-services repository uses a margin waterfall:

Revenue → Gross Profit → Contribution Margin → EBITDA

EBITDA is earnings before interest, taxes, depreciation and amortization. The waterfall analysis includes fully loaded unit economics, meaning what it costs to acquire, serve and retain a customer. It also shows gross margin by revenue stream: subscription, services and other.

For the installation fees, the skill says professional services revenue should be evaluated separately, because it is not recurring and its margins are typically lower.